# Worked example: chatting with a weather server from the C# MCP client

Priya has finished the weather server from the Model Context Protocol (MCP) server quickstart and wants to query it through Claude with the C# console client.

**Launching.** The server's path follows `--`:

```bash
dotnet run -- path/to/QuickstartWeatherServer
```

Had her server been a Python or Node script, she would have typed `dotnet run -- path/to/server.py` or `dotnet run -- path/to/server.js`. A .NET project file works as `dotnet run -- path/to/server.csproj`.

**Connecting.** The client turns that path into a `command` and `arguments`, starts the server with them, and communicates with it over stdio:

```csharp
var clientTransport = new StdioClientTransport(new()
{
    Name = "Demo Server",
    Command = command,
    Arguments = arguments,
});

await using var mcpClient = await McpClient.CreateAsync(clientTransport);
```

**Chatting.** The loop below uses `anthropicClient`, a Microsoft.Extensions.AI chat client for `claude-haiku-5-5`, and `options`, the `ChatOptions` object that carries the server's tools. `PromptForInput()` prints "Enter a command (or 'exit' to quit):" and a `> ` marker.

```csharp
PromptForInput();
while(Console.ReadLine() is string query && !"exit".Equals(query, StringComparison.OrdinalIgnoreCase))
{
    if (string.IsNullOrWhiteSpace(query))
    {
        PromptForInput();
        continue;
    }

    await foreach (var message in anthropicClient.GetStreamingResponseAsync(query, options))
    {
        Console.Write(message);
    }
    Console.WriteLine();

    PromptForInput();
}
```

Priya's three inputs each take a different path:

1. She types a weather question. `GetStreamingResponseAsync(query, options)` sends it to Claude, and `Console.Write` prints the reply as it streams in.
2. She presses Enter on a blank line. The whitespace check catches it, and the prompt reappears.
3. She types `Exit`. The case-insensitive comparison matches `exit`, and the loop ends.